The Compliance page of the Claude Console (`platform.claude.com/data-controls/compliance`) holds the **Compliance API** toggle. In a standalone Claude Console organization, an organization admin turns it on to enable the Compliance API, and the change applies immediately. If the standalone organization is on the Claude API, its next step is a new Admin API key, which reaches the Activity Feed. It does not create a Compliance Access Key.